**What counts as a "resource" in Managed Agents?**

I'm new to Claude Managed Agents (beta) and keep seeing `resources` when people create sessions. Does that mean CPU and RAM for the container?

**Answer:** It means things you attach to a session. There are three kinds: files (`file`), GitHub repositories (`github_repository`) and memory stores (`memory_store`), which hold persistent memory across sessions. This TypeScript example attaches a file, where `file` is the result of an earlier Files API upload, `agent` is your agent and `envId` is your environment's ID:

```ts
const session = await client.beta.sessions.create({
  agent: agent.id,
  environment_id: envId,
  resources: [
    { type: "file", file_id: file.id, mount_path: "/data.csv" }
  ],
});
```

The `resources` array is an argument of the session creation call, alongside the agent and the environment.